**Troubleshooting: a Claude Code command didn't run**

**Symptom: the command was ignored.**
Look at where it sits in your message. Claude Code recognizes a command only at the very start, so `please run /code-review --fix` does not trigger it. Put the command first; the text after its name becomes its arguments:

```
/code-review --fix
```

**Symptom: nothing happened while Claude was responding.**
Claude Code queues a command that arrives mid-response and runs it when the current turn finishes. Some commands skip the queue and run at once without interrupting the response, among them `/status`, `/tasks` and `/usage`. Dialog commands such as `/theme` and `/help` also open right away when you use fullscreen rendering. On versions before v2.1.234, those dialogs waited until the turn ended.

**Symptom: a colleague has a command that you lack.**
Command availability varies with platform, plan and environment. As one example, users on Enterprise plans don't see `/upgrade`.

**Symptom: none of the above applies.**
Pick the diagnostic command that matches the problem:

| Problem | Command | What it does |
| :- | :- | :- |
| Installation or configuration issue | `/doctor` | Runs a setup checkup that diagnoses the issue and can fix it |
| Runtime issue | `/debug` | Diagnoses it |
| The session went wrong | `/rewind` | Rolls code and conversation back to a checkpoint |
| A bug to report | `/feedback` | Sends the report with session context attached |